Every morning a mobile developer scrolls back through yesterday's team messages to remember what he discussed before the daily meeting. He has installed the Engineering plugin from anthropics/knowledge-work-plugins, whose `/standup` command builds an update from recent commits, PRs, tickets and chat, and he wants to know which messaging app it can use.

Messaging falls under the plugin's Chat category, written `~~chat` in plugin files as a placeholder for whichever chat tool the user connects. The MCP server included for Chat is Slack. Microsoft Teams is listed as another option.

If his company uses Slack, the included server matches it. If the company runs on Microsoft Teams, he would connect a Teams MCP server in its place. That works because the plugin describes its workflows by category, and any MCP server in the Chat category can stand behind `~~chat`.